**An unused helper agent broke session creation**

*Strange one. I added a predefined agent to my main agent's list in Claude Managed Agents, purely for later, and nothing starts it. Now creating a session with async tools returns a 400 with `async_tools_unsupported`. Coincidence?*

Probably not. When a session is created with `async_tools={"type": "enabled"}`, the API checks the model of each predefined agent that the main agent lists, including one the session never starts. If that helper's model lacks async tools support, the create fails.

The main agent's own model is checked too, after any overrides are applied, so an override counts. The advisor's model is not checked. The same code can also mean async tools aren't offered to the caller or for the configuration. Creating the session without the field gets you running, with async tools off.